**Q: Just checking my understanding of the GL Reconciler: the piece that can write files never looks at the counterparty statements, correct?**

Correct. That piece is the `resolver`, which the GL Reconciler managed-agent template in Anthropic's anthropics/financial-services repository labels the Write-holder. It has the `Read`, `Write` and `Edit` tools and no connectors. Its job is to write the exception report, the document listing breaks between the general ledger and subledger for controller sign-off, to `./out/`. The `resolver` never opens an outsider file such as a counterparty or custodian statement. Those documents may carry adversarial instructions, and the template is structured so that such a payload cannot reach a write tool.